**Briefing: Kindora Funder Discovery**

Kindora Funder Discovery is a plugin listed on the Claude marketplace, at claude.com/marketplace/plugins/kindora-funder-discovery. The listing's tagline states its purpose in one line: "Find funders who support causes like yours." The intended users are nonprofit leaders, and the intended job is funder research, meaning the work of finding out which foundations give money to causes similar to one's own.

*Scope of the data.* The marketplace listing names three activities that a user can carry out directly from Claude. A user can search a set of foundations that the listing counts as "168,000+", analyze giving patterns, and explore grant records, which the listing numbers in the millions.

*Claimed benefit.* According to the listing, the plugin helps nonprofit leaders discover aligned funders faster. An aligned funder, in the listing's sense, is one that supports causes like the nonprofit's own. The listing ties this benefit to evidence, saying that the plugin provides "real data on who funds causes like yours." The claim of greater speed is the listing's own.

*Where the work happens.* The listing invites users to make funder research "a native part of your AI workflow," so the searching and the analysis take place from Claude itself. The marketplace page carries an "Add to Claude" link, which opens in a new tab.